**Which headers can I send when getting a user profile from the Claude API?**

The Get User Profile endpoint (`GET /v1/user_profiles/{user_profile_id}`, in the beta part of the Claude API reference) lists three headers, and each one is optional:

- `anthropic-version` takes a string, for example `2026-10-21`.
- `anthropic-beta` takes an array of `AnthropicBeta` values.
- `anthropic-workspace-id` takes a string.

Credentials come on top of these. A call to `api.anthropic.com` sends `Authorization: Bearer $ANTHROPIC_API_KEY` together with `anthropic-version: 2026-10-21`. A call through Claude Platform on AWS makes use of the workspace header, sending `anthropic-workspace-id: $ANTHROPIC_AWS_WORKSPACE_ID` with the signed request.